For a school field trip planner, a developer has been pasting a paragraph about a forecast function into the teacher's question and hoping for a parsable reply. The Claude Messages API has a separate place for each: the opening request of a tool loop defines the tool and asks the question. A tool is a function that Claude can ask the developer's code to run. The body has four fields. `model` picks the model, `max_tokens` is set (here to `4096`), `tools` is an array of tool definitions, and `messages` holds the user's question.

```json
{
  "model": "claude-opus-5-6",
  "max_tokens": 4096,
  "tools": [
    {
      "name": "get_weather",
      "description": "Get the weather forecast for a city.",
      "input_schema": {
        "type": "object",
        "properties": { "city": { "type": "string" } },
        "required": ["city"]
      }
    }
  ],
  "messages": [{ "role": "user", "content": "What should I pack for Lands End today?" }]
}
```

If Claude calls the tool, a second request follows with the result.